**Q: I can't see anything about MCP in Claude for Desktop's interface. Does that mean my copy doesn't support it?**

The missing interface may simply mean that no server is set up yet. Claude for Desktop shows its Model Context Protocol (MCP) UI elements only when at least one server is properly configured. Servers are added under the `mcpServers` key of `claude_desktop_config.json`, the app's configuration file, each under its own name:

```json
{
  "mcpServers": {
    "weather": {
      "command": "uv",
      "args": ["--directory", "/ABSOLUTE/PATH/TO/PARENT/FOLDER/weather", "run", "weather.py"]
    }
  }
}
```

This example registers a Python server named "weather" with a macOS/Linux path. Save the file and restart Claude for Desktop afterward, and check that the app is on the latest version.